A Canva design that comes back with a stock landscape where the product photo should be can result from handing autofill the wrong ID. The failure happens when the upload job is still unfinished and its `job_id`, rather than the image's `asset.id`, is passed into the autofill data. The safeguard is a check made ahead of `POST /autofills`: each image field must have a confirmed `asset.id`. Both the failure and the check are described in social-content-engine, a skill that tells Claude how to work within Anthropic's small-business plugin.